A developer at a fleet-tracking startup is defining a data type for the keys its verifier loads, and wants the loader to survive key types it has no code for.

The keys come from `GET /v1/compliance/transparency_log/keys`, part of the Access Transparency transparency log (beta) in the Claude Platform Compliance API. Every entry in `log_keys` has five string fields:

- `verifier_key` is the C2SP note-verifier string `<origin>+<key_hash>+<base64 key>`.
- `key_hash` is 8 lowercase hex digits that match the key to a checkpoint's signature line.
- `fingerprint` is 64 lowercase hex digits, the SHA-256 of the DER `SubjectPublicKeyInfo`.
- `algorithm` names the key type, such as `ecdsa_p256_sha256` or `ml_dsa_65`.
- `public_key` is the base64 DER `SubjectPublicKeyInfo`.

The loader reads `algorithm` first. If the verifier does not support that value, it skips the key before parsing `verifier_key`.